Claude Code rewrites help-center articles inside a container for each client of a technical-writing shop. The client's credential is already on disk, and the developer asks what the startup script must do so that it actually gets used.

This is the sandbox setup for Linked billing (Claude Platform OAuth, in beta), where a configuration profile named `customer` holds the client's OAuth access token. Two variables select the profile, and every competing credential has to go, since each one can take precedence over the profile:

```bash
export ANTHROPIC_CONFIG_DIR=/home/agent/claude-config
export ANTHROPIC_PROFILE=customer
unset ANTHROPIC_API_KEY ANTHROPIC_AUTH_TOKEN CLAUDE_CODE_OAUTH_TOKEN
```

`ANTHROPIC_CONFIG_DIR` names the configuration directory, and the path above is only an example. Claude Code's `apiKeyHelper` is a setting rather than an environment variable, so unset it separately. The list isn't exhaustive: any other credential in the sandbox must be removed too.